**A recent tag edit that hasn't shown up**

Seeing the old value, or none at all, for a project whose tag was just changed is a reason to wait and recheck the Usage and Cost Analytics API report later. If what you want is a list containing nothing but rows without a tag value, apply the filter for usage with no value. Reporting by project tag is in beta, and its header is `analytics-usage-cost-2026-08-24`.